"The account is an admin, so listing API keys should just work," argues a developer on a school-timetabling product. His script authenticates through Workload Identity Federation, swapping an identity provider's JWT for a short-lived Anthropic token, and its Admin API calls are refused.

The federation rule explains it. The rule's `oauth_scope` is `workspace:developer`, while the service account it targets has `organization_role=admin`. In that pairing the scope caps the token below the role, so the script has Claude API access in the rule's workspace and nothing more. An `admin` role does not lift a token above its rule's scope.

To reach organization members, invites, workspaces, and API keys, the script needs a rule whose scope is `org:admin` and whose target service account has the `admin` role. That combination gives full Admin API access, apart from a few requests.